By default, the Anthropic Terraform provider fetches every item when it lists environments with `anthropic_beta_environments`. A value of 0 for the limit has the same effect as giving no limit, so zero means all items rather than none. To cap how many are retrieved, give a number to the argument `max_items`.

```hcl
max_items = 0 # all items are fetched
```